# Questions and Answers: Multi-Step and Large Operations in Salesforce REST

The answers below rest on the Salesforce API reference in the salesforce-api skill of Anthropic's claude-tag-plugins repository.

**Can one subrequest use the result of another?** Yes, with `POST /composite`, which accepts up to 25 subrequests. Each has a `referenceId`, and later ones refer back using `@{RefId.fieldPath}`. The body is `{allOrNone?, collateSubrequests?, compositeRequest:[{method, url, referenceId, body?, httpHeaders?}]}`.

**How does `/composite/batch` differ?** It also allows 25 subrequests, but they are independent: there are no cross-references and no transaction. Its body is `{batchRequests:[{method, url, richInput?}], haltOnError?}`.

**How is a parent created together with its children?** `POST /composite/tree/{type}` does it in one call, for up to 200 records in total and 5 levels of depth. The body uses `records[]` with `attributes.referenceId` and nested relationship arrays.

**Can one call hold several separate transactions?** `POST /composite/graph` runs multiple composite graphs, and each graph is its own transaction.

**What handles an export of millions of rows?** Bulk API 2.0, which is built for loading or exporting tens of thousands to millions of rows. It works asynchronously: you create a job, upload or wait, poll, and download. For an export, send `{operation:"query"|"queryAll", query:"SELECT ..."}` to `POST /jobs/query` and poll `GET /jobs/query/{jobId}`.

**How are the exported rows retrieved?** `GET /jobs/query/{jobId}/results` returns them as CSV. It takes `locator` and `maxRecords` parameters, and the `Sforce-Locator` header drives pagination.